**`low` effort as the minimum-thinking setting**

`low` is the `output_config.effort` value that minimizes thinking on Claude models with thinking always on. Since these models reject `thinking: {"type": "disabled"}`, lowering the effort level is how a Claude API request reduces cost or latency.

```json
{
  "output_config": {"effort": "low"}
}
```

No setting is needed just to keep thinking text out of responses, because always-on models omit that text by default.